**Keys that require user consent with a bootstrap server**

A bootstrap server is one way to configure Claude Desktop on 3P, alongside the app, MDM and the Enterprise Admin Console. With Claude Models on Google Cloud (Anthropic managed), the Claude API operated by Anthropic and billed through Google Cloud, five settings delivered this way are keys that require user consent:

- Project ID: `inferenceAnthropicGoogleCloudProjectId`
- Workspace ID: `inferenceAnthropicGoogleCloudWorkspaceId`
- OAuth client ID: `inferenceVertexOAuthClientId`
- Credentials file path: `inferenceVertexCredentialsFile`
- Helper script path: `inferenceCredentialHelper`